**Claude Code crashed right as it opened in fullscreen, and now it came up in the old-style interface. I didn't change anything. What happened?**

Claude Code fell back on purpose. When a session using fullscreen rendering (a research preview) crashes on your machine before it has started successfully, the next session opens in the classic renderer.

"Started successfully" has a precise meaning. The session must first draw its initial frame. After that, one of two things has to happen: it stays up for 10 seconds, or you end it yourself with `/exit`, Ctrl+C, or Ctrl+D. Quitting normally a few seconds after the first frame therefore isn't a failure. This fallback applies from v2.1.236, and sessions launched with `CLAUDE_CODE_NO_FLICKER=1` are not counted as failed starts.